Numerical scores for an integration of single-cell data across systems (different technologies or studies) can be obtained with the scib-metrics package. The integrated embedding stored as `X_integrated` is evaluated with the system label treated as the batch and the cell type annotation treated as the label:

```python
from scib_metrics.benchmark import Benchmarker
bm = Benchmarker(adata, batch_key="system", label_key="cell_type", embedding_obsm_keys=["X_integrated"])
bm.benchmark()
```

These three steps (import, construct, benchmark) are the quantitative evaluation given in the sysVI batch-correction reference of the scvi-tools skill, which ships with the bio-research plugin in `anthropics/knowledge-work-plugins`.